**Running JavaScript inside a page with Anthropic's browser-use-demo**

Running JavaScript within the context of a web page became possible in Anthropic's browser-use-demo on 12/19/25. This quickstart in anthropics/claude-quickstarts gives Claude a custom browser tool built on Playwright. The code is handed to Playwright's `page.evaluate()`, and whatever the last expression evaluates to is what comes back. The demo's changelog records the addition in `browser_use_demo/tools/browser.py`, where the action is called `execute_js`.